**Precedence between `headers` and `headersHelper`**

`headers` and `headersHelper` both supply HTTP headers for Claude Code plugin archive downloads, and each can be set on a marketplace's `url` source or on a plugin's `marketplace.json` entry. When one header name is set twice, Claude Code sends a single value. If the name is set in both places, the plugin entry's value is sent. If it is set in `headers` and also printed by the `headersHelper` command in the same place, the command's value is sent. Entry-level headers and `headersHelper` require v2.1.238 or later.